**Question:** Just started with Claude and noticed the docs share a domain with the Console. Has it always been set up like that?

**Answer:** No, that arrangement dates from November 19, 2025, when Anthropic launched a new documentation platform at platform.claude.com/docs. The move put the documentation side by side with the Claude Console, which lives at platform.claude.com, to provide a unified developer experience. Before then the docs were at docs.claude.com, an address introduced with the Claude rebrand on September 16, 2025. The November announcement said that docs.claude.com would redirect to the new location, which is useful to know when older tutorials link to it.